`UrlImageSource` identifies an image by its web address in the Anthropic C# SDK. Set its `Url` property and assign it to the `Source` of an `ImageBlockParam`. Such a block need not be alone in the message to Claude: one `List<ContentBlockParam>` in a single user message can also contain base64 images and a `TextBlockParam` with the question about them.

```csharp
new ImageBlockParam { Source = new UrlImageSource { Url = "https://example.com/chart.jpg" } }
```